**A deadline that updates every turn, and a persona that changes once**

Two kinds of instruction fit poorly in the top-level `system` field of a Claude Messages API request. One is authoritative context that keeps changing, like a session deadline or a note on how fresh the data is. The other is a policy or persona adopted deep into an agentic run, such as requiring parameterized SQL queries after dozens of cached turns, where editing `system` forces the entire history to be processed again. On supported models like Claude Opus 5.6, both go at the end of `messages` as mid-conversation system messages.